**First week with the Claude API here. People on my team say "alias" and "pinned snapshot" when they talk about the model string, and I nod along. What explains these terms?**

Read the Claude Platform page titled "Model IDs and versioning," found at https://platform.claude.com/docs/en/about-claude/models/model-ids-and-versions. It explains how Claude model IDs, aliases and pinned snapshots work, which covers both terms your teammates use.

A model ID is the string that identifies a model, and it can vary by platform. Claude Opus 4.8, for example, is `claude-opus-4-8` on the Claude API and Microsoft Foundry, `anthropic.claude-opus-4-8` on Amazon Bedrock, and `global.anthropic.claude-opus-4-8` on Amazon Bedrock (bedrock-runtime). For how such IDs relate to aliases and snapshots, the versioning page is the reference.